**Worked Example: A Cold-Start Interview With No Documents**

Suppose an in-house lawyer at a hypothetical company runs the setup interview of the employment-legal plugin, from Anthropic's claude-for-legal repository, and has neither a jurisdiction list nor templates to share. The cold-start-interview skill tells Claude to fall back to direct questions.

**Mapping the footprint.** The footprint is the set of places where the company has employees, and four questions establish it.

- *Every US state with at least one employee?* California, Florida and Texas. The skill wants all of them.
- *Every country outside the US?* None.
- *Remote-first or office-based?* Remote-first. The skill asks because remote-first, in its words, "means the footprint keeps expanding without anyone telling you."
- *Which state has the most employees?* Florida, which becomes the default jurisdiction whenever a later question names no state.

**Hiring triggers.** The next question is when legal sees an offer: every offer, only exec offers, only those with restrictive covenants, or never. The lawyer picks offers with restrictive covenants. The interview then asks what the standard offer letter contains. The footprint matters at this point because such covenants vary by state. The skill's own illustration is that non-competes are unenforceable in California and fine in Florida, and this company has staff in both.

**Termination triggers.** Three more questions follow. Does legal see every termination, performance terminations only, or RIFs (reductions in force) only? Is standard severance set by formula, discretionary, or none? Is a release always required, or only above a certain severance amount? The lawyer answers that legal sees every termination, severance is discretionary, and a release is always required.